Every night, a cleanup job at a marketing agency tries to remove each client's uploaded Claude instruction folder and counts on an error to spare any that still have revisions. It was a convenient shortcut: only empty ones ever disappeared.

That shortcut depends on beta behavior of the Skills API, which manages Agent Skills. With the `skills-2025-10-02` header, deleting a Skill returns a 400 error while any version exists. Without the header, `DELETE /v1/skills/{skill_id}` removes the Skill together with all of its versions in a single call. After migrating, this holds through `client.skills` and equally through `client.beta.skills`, so the beta namespace gives no protection.

Before dropping the header, the agency's developer should review every delete call and add a check in the job's own code that decides whether a Skill may go.